**I thought a Claude Code session was stuck in one git worktree, and that the worktrees Claude leaves behind can't be removed with normal git commands. True?**

Claude Code 2.1.157, released May 29, 2026, addressed both points for worktrees that Claude manages. First, `EnterWorktree` became able to switch between Claude-managed worktrees in the middle of a session. Second, Claude-managed worktrees began to be left unlocked when the agent finishes, so that ordinary git cleanup could act on them. The two git commands that could then clean them up were `git worktree remove` and `git worktree prune`. Both changes were stated for Claude-managed worktrees specifically, and the unlocking applied at the point when the agent finishes its work.